**Q: I keep both a Claude subscription and an API key on my machine. Will Claude Code say anything if the two clash, or does it just pick one silently?**

Claude Code flags the conflict at two points. The first is initial setup: if it finds an API key among your environment variables, it asks you to confirm which authentication method you want. The second comes after a successful login: when both the subscription and the environment variable key are active, a notification warns you that unexpected API charges are possible. The warning matters because a key in `ANTHROPIC_API_KEY` takes priority over the subscription and is billed at API pay-as-you-go rates. You can also check the active method yourself by running `/status` in Claude Code.